**How to Keep a Zoom RTMS Connection Alive and Recover It After a Close**

A server receiving Zoom RTMS streams keeps a signaling WebSocket (control) and a media WebSocket (data). Answering heartbeats and reconnecting both fall to the client, according to the RTMS connection architecture guide in the partner-built Zoom plugin (anthropics/knowledge-work-plugins).

**Step 1: Answer every keep-alive on both sockets.** Watch for messages with `msg_type: 12`, the Keep Alive Request. Reply immediately with `msg_type: 13` and copy the timestamp from the incoming message:

```javascript
ws.send(JSON.stringify({
  msg_type: 13,
  timestamp: receivedMessage.timestamp
}));
```

Attach this logic to signaling and media alike, since each requires heartbeat responses. An unanswered heartbeat ends with the connection being closed.

**Step 2: Know the timeouts.** The signaling socket tolerates roughly 60 seconds without a heartbeat response. For the media socket the figure is roughly 65 seconds.

**Step 3: Write your own reconnection.** RTMS does not reconnect automatically. Handle the `close` event and retry with exponential backoff, meaning the wait grows after each close:

```javascript
ws.on('close', (code, reason) => {
  console.log(`Connection closed: ${code} ${reason}`);
  
  // Implement exponential backoff
  setTimeout(() => {
    reconnect();
  }, retryDelay);
  
  retryDelay = Math.min(retryDelay * 2, 30000);
});
```

The handler logs the close code and reason, schedules `reconnect()` to run after `retryDelay` milliseconds, and then doubles the delay for next time. `Math.min` stops the growth at 30000 milliseconds, so the delay is capped at 30 seconds.